Reading and organizing documents stored on a computer, controlling a browser for automated web tasks, and working with native desktop apps are all things Claude can do on macOS or Windows with the right local connector. Connectors that reach the file system, local applications and native features in this way are called desktop extensions. A user needs the Claude Desktop app to use them, since Claude's web interface does not run them.